**Q: For a casual product-review selfie video in QuickDesign, I think one photo is enough for every segment and no image editing is needed. Is that how the pipeline handles it?**

That matches its default. The UGC video pipeline in the QuickDesign skill (anthropics/claude-plugins-community) calls this transition style plain talking-head UGC, meant for service explainers, creator selfie content and casual reviews. Every segment uses a single reference image, with no image edits or angle changes, and segment 1's audio goes to segments 2..N via `--reference-audio`. Each prompt describes its own action beat. The skill says Seedance 2.0 produces natural variation in gesture, gaze and micro-pose from that anchor, enough for cuts to feel intentional. The exception is a segment needing a state change from the photo, which requires an image edit in any style.